CORS is something that the token endpoint for signing in with Claude (beta) doesn't support, and this decides the client type of an app that runs only in a browser. Such an app needs a back end added, meaning a server that you run, and it should be created as a confidential client. The Claude Console names browsers under **Public client**, but that listing doesn't change the advice.